"Voodoo constants" are values in a script that come with no justification, and the scripts bundled in an Agent Skill should contain none of them: every value should be justified. Three related standards apply to the same scripts. They should solve problems rather than defer to Claude, their error handling should be explicit and helpful, and they should have clear documentation. An Agent Skill is a directory of instructions and files, and Claude can run its utility scripts through bash.